`web_tools` limits, the server-wide domain lists and the per-page token cap of self-hosted Claude Managed Agents, can clash with an individual agent's configuration. At save time, the server refuses an agent that conflicts with them, such as one listing a domain that the operator doesn't allow. For an agent that already exists and conflicts, the operator updates it before starting sessions with it.